# The Four Credential Types in the Claude Tag API: A Decision Guide

The Claude Tag API (beta, Claude Enterprise organizations only) can add, update, and delete four types of Bundle credentials. A credential is a secret that Claude Tag applies to Claude's matching requests. You choose a type by putting its name in `auth.type` and placing that type's fields next to it inside `auth`.

**The service expects a token or key in an HTTP header.** Choose `bearer`. It adds headers to Claude's request and replaces any existing headers of the same name. Its `headers` list holds objects with a `name` and a secret `value`, both required. The value is complete, scheme included, as in `Bearer YOUR_TOKEN`, and has no leading or trailing space.

**The service uses HTTP Basic authentication.** Choose `basic`, which requires the secret fields `username` and `password`. Some services want their API key as the `username`, and an empty string is an acceptable `password`.

**Claude calls a Google API.** Choose `gcp_service_account_key`. Claude Tag obtains an access token from Google and attaches it to the request. List the API hosts that Claude calls, such as `storage.googleapis.com`, in `allowed_hosts`. Google's token host doesn't need an entry.

**The service exchanges a signed JSON Web Token (JWT) for an access token.** Choose `oauth2_jwt_bearer`. Claude Tag signs the JWT with RS256, performs the exchange that RFC 7523 describes, and puts the access token in the `Authorization` header.

One behavior is common to all four choices. Once Claude's request matches the credential, Claude Tag strips any `Authorization` header that Claude itself sent. This happens even when the credential works through a different header.